To keep noise down, a warehouse-robotics team long ago put "be conservative" into the prompt for its automated code checks. Running on Claude Opus 5, the checker now returns very short reports, and engineers keep spotting bugs it never raised.

The prompt is the likely cause. Claude Opus 5 might follow instructions such as "be conservative" or "only report high-severity issues" literally and report less. The model itself reviews code with high precision and recall: it finds real bugs at a high rate per pass, and its additional findings are mostly real issues rather than false positives.

The fix is to separate finding from filtering. Ask for everything in the review prompt:

```text
Report every issue you find in this change, whatever its severity.
```

Then run a separate pass that filters the list down to what the team wants displayed.